**I'm on Claude's Free plan and mostly use my phone. I think memory is already on for me without any setup. Is that so?**

Yes. Anthropic's August 25, 2026 announcement says Claude's memory is on by default on the Free, Pro, Max, and Ultra plans, and that this holds across web, desktop, and mobile. Two details matter for you. First, saving sensitive topics such as health to memory is a separate option, and it is off by default. Second, on iOS and Android you need to update to the latest version of the Claude mobile app in order to get the most recent updates.